Rafael, a platform engineer, has deploy scripts that start six different cloud jobs. During a busy hour the scripts' requests begin to fail, although no single job has started more than 20 times. He can still start a job by hand.

These are Claude Code cloud scheduled tasks (research preview), and Rafael reached an account-wide limit. API fires, meaning HTTP POST requests to a task's own endpoint, are limited to 100 per hour for his account. **Run now** and setting a one-off task to run again share a different account limit of 100 per hour. The two are counted separately, which is why **Run now** still works for him.

Over either limit, the action fails until the limit resets, and neither has overage. Each task also has its own limit of 30 per hour, shared by all three actions.